A technical writer wants to build a small Claude Code extension for her documentation project, and setting up a catalog just to load one add-on seems excessive.

Claude Code 2.1.157 removed that step. Plugins in `.claude/skills` directories began loading automatically, with no marketplace required. The release also added a command that scaffolds a new plugin in `.claude/skills`:

```
claude plugin init <name>
```

She replaces `<name>` with her plugin's name, and because the scaffold lands in `.claude/skills`, Claude Code loads it automatically.

When she manages plugins from inside a session, she gets typing help as well. Version 2.1.157 added autocomplete for `/plugin` arguments, covering subcommands, installed plugin names and plugins from known marketplaces.